**Questions and answers: the HIPAA compliance card and the BAA email on Claude Models on Google Cloud (Anthropic managed)**

These answers apply to the Claude Console for Claude Models on Google Cloud (Anthropic managed), the Google Cloud offering in which Anthropic runs the Claude API.

*Our negotiated pricing started this morning. Why is there no **HIPAA compliance** card?*
The card can need a day or longer to appear once pricing is in effect. While waiting, verify the other two conditions: you opened the Console with `roles/claude.admin`, and the organization has no zero data retention (ZDR) arrangement. If the card stays absent, or you can't meet a condition, reach out to your Anthropic account representative or the Anthropic sales team.

*We do have ZDR. What is the path?*
Use another Google Cloud project to set up a separate organization. Active negotiated pricing with Anthropic is required for that new organization too.

*Who is told when we accept the Business Associate Agreement (BAA)?*
Anthropic emails the acceptance record to whichever address was entered during account setup.

*Can a colleague receive a copy?*
Yes, one extra address is allowed, provided you enter it before accepting and it is in the same domain as the setup address. A setup address on a public email provider rules out the second address.

*We accepted, but no email arrived. Where is our copy?*
Look at your workspaces. When any of them has a customer-managed encryption key (CMEK), Anthropic might not email the record. Go to the card in the Claude Console and download the BAA there.